A sustained response that joins an arguable claim, textual evidence and analysis, plus a counterclaim when the piece is an argument, is the writing goal for high school ELA students. Three phases lead up to it. Students annotate through a specific analytical lens, rereading for different purposes when the passage is short. They discuss with one another while the teacher probes instead of directing, citing passages by line in a Socratic Seminar. They also analyze the effect and intent of one precision craft move. Anthropic's `k12-lesson-plan-creation` skill sets out these phases for grades 9–12.